# The `stop_reason` field in the Claude Messages API

A request to the Claude Messages API either fails or succeeds. An error signals a failure in processing the request. A successful response always carries `stop_reason`, a field that explains why Claude stopped generating. Success therefore doesn't guarantee a finished answer, and application code reads `stop_reason` to choose among four actions: use the response as it is, continue the conversation, retry, or fall back to another model.

The field sits at the top level of the message object:

```json
{
  "id": "msg_01234",
  "type": "message",
  "role": "assistant",
  "content": [
    {
      "type": "text",
      "text": "Here's the answer to your question..."
    }
  ],
  "stop_reason": "end_turn",
  "stop_sequence": null,
  "stop_details": null,
  "usage": {
    "input_tokens": 100,
    "output_tokens": 50
  }
}
```

Alongside it are an `id`, a `type` of `"message"`, a `role` of `"assistant"`, the `content` blocks, and a `usage` object that counts `input_tokens` and `output_tokens`. In this ordinary `end_turn` response, the two companion fields `stop_sequence` and `stop_details` are both `null`.

No value appears more often than `end_turn`, which means that Claude completed its response naturally and the content is ready to use. With the Anthropic Python SDK, the text is read block by block:

```python
client = anthropic.Anthropic()

response = client.messages.create(
    model="claude-opus-5-6",
    max_tokens=1024,
    messages=[{"role": "user", "content": "Hello!"}],
)
if response.stop_reason == "end_turn":
    for block in response.content:
        if block.type == "text":
            print(block.text)
```

The name `stop_sequence` has two uses. It is one of the values that `stop_reason` can take, and it is also a separate response field. When a request supplies custom strings in `stop_sequences` and Claude emits one of them, `stop_reason` is `"stop_sequence"`, and the `stop_sequence` field identifies which string fired.